**Q: Planning a migration to Claude Opus 5.6. Our C# wrapper always sends thinking as disabled. Does that need to change first?**

Yes. Claude Opus 5.6 returns a 400 error for a request containing this, at every effort level:

```
thinking: {"type": "disabled"}
```

No choice among `low`, `medium`, `high`, `xhigh` and `max` makes it acceptable. If you ran an earlier model with thinking off, omit the field altogether. It's named `Thinking` in C# and Go, and `thinking` elsewhere.

Adaptive thinking is always on for Claude Opus 5.6, so dropping the field avoids the error without turning thinking off. To manage how much the model thinks and what a request costs, use the effort parameter.